**Q: I heard Claude Science tied the record for scattering amplitude calculations at nine loops, but that no expert has checked it. True?**

That is mistaken in two ways, going by Anthropic's December 15, 2026 announcement. First, Claude Science went beyond the record instead of tying it: it computed a nine-loop scattering amplitude, which is one loop past the previous record, and it did so from a simple prompt. Second, the result was checked. Anthropic said that a physicist who had helped set the previous record verified the nine-loop result.